**Q: Zoom Cobrowse SDK: how do I tell whether a session is live, dropped or over?**

Use the session events. According to the cobrowse-sdk skill in the Zoom plugin, a partner-built Claude plugin in Anthropic's knowledge-work-plugins GitHub repository, session events in the Zoom Cobrowse SDK track three states of a session: connected, disconnected and end. The skill lists this tracking as the fifth and last step of the typical session lifecycle. It follows initializing the SDK on the customer and agent pages, generating role-specific JWT tokens, the customer starting a session and receiving a PIN, and the agent joining with that PIN.